While scoping a refactor in Claude Code's plan mode, mobile developer Jonas pasted a link to an architecture page made by a coworker. Claude Code stopped to ask permission, which surprised him because both of them work at the same company.

The page is a Claude Code artifact, an interactive web page published to claude.ai on Pro, Max, Ultra, Team, and Enterprise plans. In plan mode, Claude Code asks before the Artifact tool reads an artifact that someone else in the organization made. That question comes in addition to any prompt his permission mode or rules already call for. Jonas approves it so Claude can read the page for the plan.

Claude may read an artifact with the WebFetch tool instead. In that case, WebFetch's own prompting rules still apply to the request.